The purpose of context editing on the Claude API is to make room in the context window by clearing old tool uses or thinking from the conversation. It is not a savings lever. Every clearing pass rewrites the cached conversation, which works against prompt caching, and in the run measured for Anthropic's platform docs the feature cost more than it saved. A developer should reach for it when window space is the problem, not when the bill is.